**Separating output layout from triggering**

How a Claude Code plugin agent formats its results does not belong in its trigger scenarios. A review scenario, for instance, can note that the user asks for a review and then tell the agent to report findings "as specified in the Output Format section", without spelling out that format in the bullet. Anthropic's plugin-dev plugin states this rule, that a scenario carries the trigger condition only, in the `triggering-examples.md` reference of its agent-development skill.